**I'm confused by the math. MCP ships a spec every six months, but someone told me each release takes eight months. Can both be true?**

Both are true, because the cycles overlap. Each Model Context Protocol (MCP) specification release has an eight-month cycle, running from the start of planning to publication. Planning for the next release starts 2 months before the current release is published, so for those two months one release is being finished while the following one is being planned.

Subtract the two-month overlap from the eight-month cycle and you get the six-month spacing. For example, planning for a September release begins 2 months before the preceding March release comes out.